# Comparing Claude Code's three permission-related hook events

`PreToolUse`, `PermissionRequest` and `PermissionDenied` all concern whether a tool call goes ahead, but Claude Code fires them at different moments.

| Event | Moment |
| :- | :- |
| `PreToolUse` | Before a tool call executes; able to block it |
| `PermissionRequest` | A tool call needs a permission decision |
| `PermissionDenied` | Auto mode has denied a tool call |

**Conflicts in `PreToolUse`.** More than one hook can return a permission decision for the same call. Claude Code keeps the strictest, and the ranking from most to least restrictive is `deny`, `defer`, `ask`, `allow`. Some sample combinations:

- `allow` and `ask` resolve to `ask`.
- `ask` and `defer` resolve to `defer`.
- `allow`, `defer` and `deny` resolve to `deny`.

**Answering with `PermissionRequest`.** These hooks run when Claude Code is about to ask you for permission. A hook that writes a JSON decision with `"behavior": "allow"` to stdout answers for you. For a tool that requires user interaction, such as `ExitPlanMode`, the allow also needs `updatedInput`, or the prompt still appears. Keep the matcher narrow, since an empty matcher or `.*` would auto-approve every tool permission prompt.

**Reacting with `PermissionDenied`.** This event covers auto mode denials whether or not the classifier gave a verdict. Returning `hookSpecificOutput.retry: true` in JSON informs the model that it may try the denied call again. That field has effect only after a verdict: where the classifier produced none, Claude Code disregards `retry`.